The Zoom Marketplace portal holds the webhook logs for a Zoom app, according to the webhooks subscriptions reference in the partner-built Zoom plugin of Anthropic's `knowledge-work-plugins` repository. The path it gives is Marketplace portal → App → Webhooks → Logs. Checking these logs is one of the items in the reference's guidance on testing Zoom webhooks, next to exposing a local endpoint with ngrok and validating signature handling.